**Why can't AI sign off on business logic and security in Zoom plugin skills?**

Each of the two has its own reason in the contributing guide (CONTRIBUTING.md) of the partner-built Zoom plugin in anthropics/knowledge-work-plugins. Business logic requires human review because it involves "Zoom-specific requirements and policies." Security practices require human review because they "Must be verified against official guidance." Contributors are allowed to use Claude or other AI assistants to help create or improve the Zoom agent skills, but the guide places these two areas, together with technical accuracy and real-world gotchas, among the tasks that a person has to review.